**Code sessions or saved SSH passwords that stop working in Claude Desktop**

Where claude.ai admin settings apply, Code sessions that will not start or resume on a computer can have two causes introduced as breaking changes in Claude Desktop v3.1623.0 (2026-10-20). The computer's Claude Code managed-settings file may fail to load, which blocks sessions until it is repaired. Or it may set the local-session ban, which leaves running sessions alone: `disableDesktopLocalSessions`, honored as the boolean or, unlike in earlier versions, as the text "true". Saved SSH passwords that remain stored but are no longer offered or used point to the saved-password ban in the same settings, `disableSshSavedPasswords`.